Planning a maintenance window, an operator asks what happens to running agents if he restarts the OpenShell gateway on the sandbox host. His team runs Claude Managed Agents with the openshell-policy reference from Anthropic's claude-quickstarts repository.

Every session on that host is interrupted. OpenShell's Docker driver stops every sandbox when the gateway shuts down, and worker connections run through the gateway.

The restart has a second cost. The gateway's log buffer is in memory, so a restart leaves an audit gap for every sandbox the collector held a cursor for, whether it was running or not. The collector is the part that reads the gateway's log stream. After such a gap, `shrink`, which helps turn what sessions used into a proposed diff of a profile's `policy.yaml`, refuses on every profile for a full window. ARCHITECTURE.md suggests that `shrink` could ignore gaps on sandboxes that had no worker at the time.